Thinking in the hundreds of tokens at one setting and in the thousands at the next: that gap appeared when Anthropic sent Claude Opus 5.5 one prompt three times per setting. The lower setting showed 234–275 thinking tokens alongside 655–722 output tokens. The upper one showed 2,958–6,427 thinking tokens alongside 3,352–6,835 output tokens. Results will change with another model or prompt. The two settings were the `xhigh` and `max` levels of effort in the Claude API.